Government teams that want programmatic access to Claude in an environment authorized up to FedRAMP High have two cloud options: AWS GovCloud and Google Cloud. Both offer the Claude API. Anthropic's Claude for government page adds that the API obtained from Anthropic itself, including Claude Platform on AWS, is "not FedRAMP authorized today," and it directs those who need a FedRAMP environment to Amazon Bedrock or Google Vertex.